The first draft of a personal benchmark comes from Claude itself. In the Claude Academy course "AI Fluency for Scientists" (beta), you open your course chat, where Claude already knows your work, and ask for a five-item benchmark. The second half of the prompt sets the form of each item:

```
For each item, write out a short made-up input in full, as text, and say what a passing answer looks like. Don't just describe the input, and don't rely on any file from me.
```

An input is the material that Claude works on when the item is run.